Versions 4.6, 4.7 and 4.8 of Claude account for four Anthropic documents, with one model in each.

| Model | Detailed documentation |
|---|---|
| Claude Sonnet 4.6 | https://www.anthropic.com/claude-sonnet-4-6-system-card |
| Claude Opus 4.6 | https://www.anthropic.com/claude-opus-4-6-system-card |
| Claude Opus 4.7 | https://www.anthropic.com/claude-opus-4-7-system-card |
| Claude Opus 4.8 | https://www.anthropic.com/claude-opus-4-8-system-card |

Sonnet 4.6 and Opus 4.6 do not share a link. Each document takes the model's name followed by "System Card", as in Claude Opus 4.7 System Card.